A topic lesson followed by a "Try It Out" lesson is the pattern that repeats four times in the middle of one Claude Academy course. The pairs are "Next Token Prediction" with "Try It Out: Next Token Prediction", "Knowledge" with "Try It Out: Knowledge", "Working Memory" with "Try It Out: Working Memory", and "Steerability" with "Try It Out: Steerability". Together these pairs form the four core sections of "AI Capabilities and Limitations".